**Naming specific tools in a web fetch URL filter**

To include or exclude a particular tool's results as a supply of URLs for the Claude API web fetch tool, a beta Messages request points at a tool already present in `tools[]`. Client tools are named under `url_sources.client_tool_results`, and server tools under `url_sources.server_tool_results`. The pointer is an object in the `tools` array of an `only` or `except` filter, with a `name` string and `type` set to `"tool_reference"`. Here `lookup_links` stands for a client tool the request defines.

```json
"client_tool_results": {
  "type": "except",
  "tools": [{"type": "tool_reference", "name": "lookup_links"}]
}
```